Suppose the reference image for a video shows a crystal in the subject's mouth and the prompt says "mouth is now empty — no crystal visible". That line cannot reliably remove the crystal, because Seedance, the video model QuickDesign offers as Seedance 2.0, anchors strongly on the reference image instead of taking it as a style hint. Where no such conflict exists, the action line is enough to set which props and accessories are present. Both points, the default and the conflict case, come from the QuickDesign skill's `narrative-arc.md` reference.